**Retrieve a Memory Version on Google Cloud (Anthropic managed)**

On Google Cloud, Anthropic managed, the Claude API's beta Retrieve a Memory Version endpoint lives under `claude.googleapis.com`. The URL includes your project, the `global` location, and your workspace, then `/invoke` followed by the usual memory store path. It returns one entry of a memory's history. The bearer token comes from `gcloud`:

```bash
curl https://claude.googleapis.com/v1/projects/$ANTHROPIC_GOOGLE_CLOUD_PROJECT/locations/global/workspaces/$ANTHROPIC_GOOGLE_CLOUD_WORKSPACE_ID/invoke/v1/memory_stores/$MEMORY_STORE_ID/memory_versions/$MEMORY_VERSION_ID \
    -H 'anthropic-version: 2026-10-21' \
    -H 'anthropic-beta: agent-memory-2026-07-22' \
    -H "Authorization: Bearer $(gcloud auth application-default print-access-token)"
```